Rafael manages a restaurant and uses Claude Max for menus, rotas and supplier emails. He is considering prepaying for extra use ahead of the holidays, but he fears that doing so would switch him to pay-as-you-go and that he would lose what his subscription already includes.

Claude usage bundles do not replace a plan's included usage. A bundle is a discounted pre-purchase of usage credits, offered on Pro, Max, Ultra and Team plans, and the included usage works the same as before the purchase.

The order is fixed: Rafael first uses what Max includes. Bundle credits apply only after he has exceeded the plan's limits and is using usage credits. If he regularly goes past those limits, he can enable usage credits and buy a bundle in Settings > Usage, keeping in mind that the purchase is non-refundable.